A growth analyst at a subscription app has two stubborn numbers: too few people commit after their first chat with the assistant, and too few come back the next day. She is looking for evidence that changing the model, or how much it reads up front, moves either one.

The Claude customer case study on Juno, an AI health assistant for people with chronic illness, reports results for both. Juno increased next-day retention 10% across 4,000 users after using Claude's large context window, the amount of text a model can take in at once, to process its onboarding flow. That onboarding is about 50 slides of personal history, which Claude Opus read in one pass. Juno also lifted first-conversation conversions 3-4% after moving from Claude Sonnet to Claude Opus. These figures describe Juno's own users.